An internal admin panel for a newsroom needs a dropdown of Claude models. The developer loops directly over `$client->models->list()` and finds that the loop variable isn't a model at all.

List calls in the Claude API PHP SDK return a page, meaning one portion of the results. Running `foreach` on a page iterates over pages, which is why individual models never showed up. Two methods give access to the items. `pagingEachItem()` fetches all of them, and `getItems()` returns only those on the current page.

A dropdown should be complete, so the first method fits:

```php
foreach ($client->models->list()->pagingEachItem() as $model) {
    echo $model->id, "\n";
}
```

A quick preview that needs just the current page of models could call `getItems()` on the page.